**A "critical evolution" for knowledge work**

A critical evolution in what AI makes possible for knowledge work is how one technology executive regards the model Claude Fable 5. The judgment is his own, and it comes from someone with years of experience placing AI in products that lawyers and accountants trust. That executive is Joel Hron, who serves as CTO at Thomson Reuters.